**Twelve skills for advertising on Snapchat**

Twelve skills for Snapchat advertising work are bundled in one plugin in the Claude marketplace on claude.com. The set runs from campaign planning, vertical creative, targeting and pacing through QA of Snap Pixel and the Conversions API to reporting, testing and optimization. The plugin that offers this set of 12 is named Snapchat Ads – Automations.app.